"It works beautifully until the next morning," says Tobias, whose Claude API agent audits supplier contracts for a furniture maker. He enabled tool-result clearing, which drops old, re-fetchable tool results, and compaction, which distills a long conversation into a summary. Each session stays a manageable size, yet every new session rereads the same contracts as if it had never seen them.

Tuning either feature will not fix this. Clearing and compaction both act only on the current context, and a new session begins with an empty window, so they have nothing to work on. For information that must survive from one session to the next, Tobias needs the memory tool, `memory_20250818`. The agent writes its findings to files under `/memories`, his application stores those files, and a later session reads them first and builds on them instead of starting over.